Meta Muse, Grok Bot, ChatGPT Dots and Claude Duet are named together as examples of shopping agents in a Claude marketplace listing, which says that users can "get ready for shopping agents like" these four. The plugin behind that claim brings GEO and SEO data from Botify into Claude and is listed under the name Botify MCP.